**House rules scattered across prompts**

A marketing agency has a procedure for writing client reports. Its developer has copied the procedure into five different prompts for Claude, and the copies have drifted apart. He wants one packaged version that lives in a single place.

An Agent Skill on Claude Platform suits that goal. A skill is organized as a folder, and it uses a file named `SKILL.md` that follows a defined format. For the agency, this means creating a folder for the reporting skill and writing a `SKILL.md` in the required format. The format is defined by the platform, so he should look it up before inventing a layout of his own.

The Agent Skills overview describes the folder structure, the `SKILL.md` format and the loading behavior. Its address is `https://platform.claude.com/docs/en/agents-and-tools/agent-skills/overview.md`.